**Q: How do I get rid of one memory without wiping my whole memory store?**

Use the Delete a Memory endpoint in the Claude API, which is in beta. It removes a single memory, and the request is an HTTP `DELETE` whose URL names both the memory store and the memory inside it:

```
DELETE /v1/memory_stores/{memory_store_id}/memories/{memory_id}
```

Replace `{memory_store_id}` with the ID of the store (`memstore_...`) and `{memory_id}` with the ID of the memory (`mem_...`). Keep in mind that the memory's versions survive the deletion. The List Memory Versions endpoint keeps returning them while they are retained.